**Q: What audience does the MCP tunnels Helm chart for Claude Platform use if I leave it alone, and how do I change it?**

The default is `api.anthropic.com`, written with no scheme. That detail matters because the setup component of MCP tunnels on Claude Platform (research preview) authenticates to the Tunnels API by exchanging an OIDC JWT through your federation rule, and audience is one of the ways the exchange can fail.

Compare the default against your rule. A rule whose audience is `https://api.anthropic.com` carries a scheme that the chart's default lacks. In that case, set the chart value `api.wif.audience` to `https://api.anthropic.com` so the two match.